**Q: How do the Zoom plugin's token manager examples report failures? I'm porting between Node and Python and want to know what differs.**

The two `ZoomS2SAuth` classes in the authentication-flows guide of the partner-built Zoom plugin (Anthropic's knowledge-work-plugins repository) take different approaches. Node.js builds its own messages. A failed token request throws an error made from the `error` and `reason` fields:

```javascript
const err = await response.json();
throw new Error(`Token error: ${err.error} - ${err.reason}`);
```

A failed API call throws an error with the HTTP status and the error body:

```javascript
const err = await response.json().catch(() => ({}));
throw new Error(`Zoom API ${response.status}: ${JSON.stringify(err)}`);
```

Python relies on the `requests` library instead, calling the same method after token requests and API calls:

```python
response.raise_for_status()
```